**Q: How can I see which connectors our members are blocked from requesting in claude.ai? I'd like to pull the list programmatically.**

Call the List Connector Request Blocks endpoint of the Claude API: `GET /v1/organizations/connector_request_blocks`. A Connector Request Block is a record that stops your organization's members from asking for one directory connector in claude.ai, and this endpoint lists your organization's blocks. Results are ordered with the most recently set block first, so the top of the first page shows the latest changes.

The endpoint belongs to the Connectors API, which is in beta and available to Claude Enterprise organizations only. Each request needs the header `anthropic-beta: ce-connectors-2026-09-16`.